**Q: I'm new to OAuth and writing an MCP client. The server's 401 came back with a `WWW-Authenticate` header that has something called `resource_metadata` in it. What am I supposed to do with that?**

Extract the URL and send a GET request to it. Under the Model Context Protocol (MCP) specification, version 2026-07-28, `resource_metadata` points to the server's Protected Resource Metadata, the RFC 9728 document in which an MCP server says where its authorization servers are. The MCP server responds to your GET with that metadata, and it contains the authorization server URL, listed in the `authorization_servers` field.

When the header carries this URL, your client must use it. Constructing well-known URIs is the fallback for responses where `resource_metadata` is absent.